A job that has Claude analyze many research paper PDFs by URL does not have to give up URL retrieval when it is submitted as a batch. Batched requests on Claude Platform may include the same fetching tool that ordinary Messages API requests use, and the pricing of its calls does not differ between the two routes. The tool in question is web fetch (`web_fetch`), and the batch route is the Message Batches API.